**The advisor in Claude Managed Agents**

An advisor is a model that a Claude Managed Agents session's primary thread can consult mid-turn for strategic guidance. It must be at least as capable as the agent's own model. To configure one, add an entry of this type to the agent's multiagent roster, and name the `model` to consult in that entry:

```json
{"type": "advisor"}
```